A fallback credit token is what a refusal can carry for a developer's own retry. Under the Claude API's server-side fallback beta, with structured outputs or strict tool use and a requested or fallback model later than Claude 5.5, a refusal after output that didn't match the schema affects it. If that output was a tool call, the refusal has no token. If it was JSON output, redeeming the token can return a 400 error. On that error, send the request without the token when no server tool ran. When one did run, return the error to the caller, because a retry runs and bills the tool again.